**Q: `claude ultrareview` quit on me before printing anything. If I just run it again, will it pick up where it left off?**

It won't. When Claude Code's `claude ultrareview` subcommand exits before the findings arrive, those findings never reach your terminal, even though the review itself may still be running in the cloud. A second invocation starts a new review rather than resuming the earlier one. That matters for cost: the new ultrareview (a research-preview, multi-agent cloud code review) uses another free run if you have one, or otherwise bills as usage credits. Keep this in mind before adding automatic retries to a script.